For a marketing agency's campaign agent, a script fetches the agent's configuration, changes the toolset-wide setting so that calls need sign-off, and sends everything back. Most tools now wait. Two that have their own settings keep running as before.

The script changed only `default_config.permission_policy`. In Claude Managed Agents on Amazon Bedrock (beta), a `configs` entry (a per-tool setting within a toolset) that is read and sent back keeps its permission policy, even when the toolset's policy changes. An entry's policy also overrides the toolset's, so the two tools follow their old value. An entry first sent with no policy can be affected too, since it was saved with the toolset's policy from that earlier request.

The fix is for the script to set `{"type": "always_ask"}` on the toolset and on each entry that shows another policy, then read the agent back to confirm.